**Whole shop section on Etsy, one language, consistent wording. Possible with Translate Listings for Etsy?**

Yes, with the `translate-many-listings` skill. This part of the Translate Listings for Etsy plugin, available in the Claude marketplace, translates several Etsy listings into one language and uses the same words throughout the set. Each listing is sent after approval. The skill is meant for cases such as a seller who wants a shop section translated or who has a list of listings to translate, so a full section going into one language is a case it is built for.